**From a user's typed question to the first turn**

A Go program reads a question into a string variable and wants Claude to answer it using tools. Before the Anthropic Go SDK's beta tool runner can start, the string has to become a text block, the block a user message, and the message an element of the request's message list:

```go
question := "When is the next train to Lyon?"
messages := []anthropic.BetaMessageParam{
    anthropic.NewBetaUserMessage(anthropic.NewBetaTextBlock(question)),
}
```

The helpers used for this are the Beta ones, `anthropic.NewBetaTextBlock` and `anthropic.NewBetaUserMessage`.